People move between teams at Fatima's publishing house almost weekly. As the IT administrator, she wants a Rust job that puts newcomers on the right team in the Anthropic organization and takes leavers off it.

The Anthropic Rust SDK manages who belongs to an RBAC (role-based access control) group through the beta sub-resource `client.beta().organization().rbac_groups().members()`.

Current members come from `list(MemberListParams)`, which sends `GET /v1/organizations/rbac_groups/{rbac_group_id}/members` and returns `Page<BetaRbacGroupMember>`. A newcomer joins through `add(MemberAddParams)`, which sends `POST /v1/organizations/rbac_groups/{rbac_group_id}/members` and returns `BetaRbacGroupMember`. A leaver goes through `remove(MemberRemoveParams)`, which sends `DELETE /v1/organizations/rbac_groups/{rbac_group_id}/members/{user_id}` and returns `BetaDeletedRbacGroupMember`.

```rust
// params: MemberAddParams
client.beta().organization().rbac_groups().members().add(params).await
```

The write methods here are named `add` and `remove`, not `create` and `delete`.